Every night, a bike-rental startup starts an agent that reconciles station inventory counts. The developer treats each run like a one-off request: it finishes, she reads the result, and she assumes the record of the run disappears. Weeks later she finds the old conversations still there.

This is the expected behavior of Claude Managed Agents, which is in beta. A session is one run of an agent in its own sandbox, and it is a stateful resource. Its transcript remains until she deletes it. In the Python SDK, each nightly call like this one creates such a resource:

```python
session = client.beta.sessions.create(
    agent=agent.id,
    environment_id=environment.id,
)
```

If she wants to keep only recent runs, deletion is her job. Recording which sessions the nightly job creates gives her a list to work from when she removes older transcripts.